During a review, a security engineer named Farah reads her company's Claude Code configuration and sees that sandboxing is turned on. A colleague assumes this confines everything the coding tool does, including reading files, writing files and fetching web pages. Farah wants to know whether that is true.

It is not. In Claude Code settings, the `sandbox` property only applies to the `Bash` tool. The README for the settings examples in the anthropics/claude-code repository says that it does not apply to other tools, naming Read, Write, WebSearch, WebFetch and MCPs as examples. It also does not apply to hooks or to internal commands.

Farah should therefore count the `sandbox` property as a control on `Bash` alone. Other examples treat those areas separately: `settings-strict.json`, for instance, denies the web fetch and search tools and blocks user- and project-defined hooks.